**Q: I'm scripting our Claude Tag setup end to end. Can my script swap a Bundle's connectors and clean up old Bundles too?**

No, those two steps have to happen in claude.ai. A Claude Tag Bundle, the named set of access that Claude can use in a Slack channel or workspace, can be created and edited in either place: claude.ai or the Claude Tag API, whose Create Bundle endpoint is in beta. Changing a Bundle's connectors and deleting a Bundle are possible only in claude.ai. Your script can therefore handle creation and edits, while connector changes and removals stay manual. Keep this in mind for test runs, since any extra Bundle the script creates must be deleted in claude.ai.